Before a proposed AI use case gets a classification, someone has to check whether the team has already registered it. That record is the use case registry inside the practice profile file `~/.claude/plugins/config/claude-for-legal/ai-governance-legal/CLAUDE.md`. Claude is instructed to look there for either a direct match or a close one, and a direct match is applied as it stands. This check is Step 2, registry lookup, of the use-case-triage skill in the ai-governance-legal plugin from Anthropic's claude-for-legal GitHub repository.